**A click that leaves the allowlist**

Say the browser is on an approved site and a click follows a link to a different host. Your allowlist function isn't consulted. The same holds for a submitted form, a redirect, or a request the page fires by itself, all of which only your driver can observe. The function in question is the browser toolset's URL policy (`url_policy` in Python, `urlPolicy` in TypeScript, beta), and its trigger is limited to `navigate` with a URL. Even `navigate` bypasses it for `"reload"`, `"back"` and `"forward"`.